A router keyed only on the tool name can send a browser `screenshot` call to the computer handler, or hand a member call to a custom tool that happens to share the name. Applications using the Claude Messages API client toolsets (`computer_toolset_20260801`, `browser_toolset_20260801`) avoid this by dispatching on `toolset_name` together with `name`. The router must also execute multiple member calls from one turn in the order given; such a group is a batch action.